Claude Community Ambassadors, the members of Anthropic's program for local Claude community leaders, host meetups, workshops and hackathons that bring together the builders in their city. Anthropic covers the event funding and supplies ready-to-use content, swag and promotion through its own channels. Ambassadors are the hosts of Claude Community Events, which take place globally.